**User-scope rule files as organization-wide policy**

The user-scope rule files of Claude Code's security-guidance plugin live in `~/.claude/` and apply to every project on a machine. There are two kinds: `claude-security-guidance.md`, which adds guidance for the model-backed vulnerability reviews, and `security-patterns.yaml`, which adds string-match rules that run on each edit. An administrator can distribute organization-wide rules by pushing the user-scope file into `~/.claude/` through device management.